`anthropic_access` and `cmek_preserve` are the two event types of Access Transparency, and each has its own trigger. The first appears only when a human at Anthropic views covered content. The second appears when content is preserved beyond the standard retention window, whether a human reviewer or an automated safety pipeline started the preservation. No other event can be initiated by automated processing. Both types arrive on the Compliance API Activity Feed with the same fields, so one parser handles both.